**What stays on the union and what moves when reading Claude API messages in Java v3**

Reading a request message in Java SDK v3 (API version `2026-10-21`) happens at two levels, since `MessageParam` is now a union of one class per role. At the union level, `role()` works unchanged and `content()` gives a `MessageContentParam`. Beta code receives `Optional<BetaMessageContentParam>` there and has to allow for an empty value, as a system message may carry no content. The underscore accessors `_role()`, `_content()`, and `_additionalProperties()` sit one level down, on the role's class. To reach them, first call `asUser()`, `asAssistant()`, or `asSystem()`.